**Q: I always write "Done when CI is green" on my Claude Tag tasks. That's objective, so Claude can close them itself in any channel, right?**

Only where Claude can see CI. In Claude Tag (Claude in Slack), an end condition must be observable by Claude, and "Done when CI is green" requires access to CI. What Claude can reach in a channel comes from that channel's connections, the tools an admin linked for it, like GitHub or Drive.

If the proof lives in a system the channel isn't connected to, Claude has no way to confirm the check passed. In that case, change the condition to one you close yourself, such as having Claude prepare a result and post it in the thread for your approval.